**I append everything I streamed to the conversation history so nothing gets lost. One strict tool call has truncated arguments. Should I include it in the follow-up request anyway?**

Leave it out. A streamed call to a strict tool (`strict: true` in the Claude API tool definition) can end unfinished after you've already received some of it. You can recognize the result: the `tool_use` block stays open, no `content_block_stop` event arrives for it, its input is cut short, and no other block comes after it. That open block must not be sent back in your next request. Change your history code to track which blocks received `content_block_stop`, so that it can spot the open one and drop it. Don't run the truncated call either.